An overridden `execute` on a beta browser toolset driver (Anthropic Python or TypeScript SDK) starts running once three configured checks are done: the URL policy, the file policy, and `confirm`. Code placed before the call to the parent's `execute` therefore comes after all three. It may change the input, and the SDK doesn't check that changed input again.